# Flashcards: special cases in Compliance API access

**Card 1.** *Which credential reads a flagged message?*
An access token. It is used in place of a Compliance Access Key or a Console Admin API key.

**Card 2.** *Two Anthropic key types do not work with the Compliance API. Name them.*
The Analytics API key, which serves the Claude Enterprise Analytics API, and the Claude API key (`sk-ant-api03-...`), which calls Claude models. The two that work are the Compliance Access Key (`sk-ant-api01-...`) and the Console Admin API key (`sk-ant-admin01-...`).

**Card 3.** *Which organizations skip the standard setup steps entirely?*
Linked Claude Console organizations (those under a Claude Enterprise parent organization) that have accepted the Enterprise Frontier Safeguards and Enterprise Data Controls terms. Accepting the terms turns the API on.

**Card 4.** *On Claude Platform on AWS, does calling Update Compliance Settings need a different IAM action than the Console toggle?*
No. Both need `UpdateComplianceSettings` on `Resource: "*"`, and the toggle is used with the Admin role. No key is created afterward.

**Card 5.** *How does Claude Models on Google Cloud (Anthropic managed) enable the API and read the Activity Feed?*
With `roles/claude.admin`, open the Claude Console from the Google Cloud console and turn on the **Compliance API** toggle. Then send Google Cloud credentials to the base URL without the workspace, followed by `/v1/compliance/activities`.

**Card 6.** *A Claude Console organization on the Claude API sees page-not-found on the Compliance page. What comes first?*
Confirm the admin role and the absence of a parent organization. If both hold, the organization might not be eligible for self-service enablement, so contact the account team or Anthropic support.